Joel, a content designer with a wrist injury, avoids the mouse. He needs to review his team's design system in Claude, which holds the colors, typography, components, and layout patterns that Claude applies to new designs.

Keyboard shortcuts handle navigation. A design system opens as a list of sections next to the section he's reading, and these keys apply:

- Return on a section in the list moves into that section.
- Cmd+F6 (Ctrl+F6 on Windows) moves between the list and the section.
- Cmd+Z (Ctrl+Z on Windows) undoes a change, provided he isn't in a text box.

One limit affects him. Tab doesn't reach the live component previews, so they can't be operated from the keyboard. He can still read each component's name and notes. Design systems are in beta on Pro, Max, Team, and Enterprise plans.